**Giving parallel helpers common context plus their own job**

When a lead agent splits work, each helper gets the shared instructions along with its own piece. In the September 18, 2026 Claude Cookbook notebook "Multi-agent teams under latency pressure and budgets", written in Python on the Messages API, a helper's first message has up to three parts in order: common text, the individual brief, and, under latency pressure only, a sentence saying that time matters.

```python
f"{args['base_instruction']}\n\n{brief}".strip() + time_matters
```

Every brief that fits under the `MAX_HELPERS` cap becomes one helper launched with `asyncio.create_task`. The briefs come from the `per_helper_instructions` list that the lead sends to the `create_subagents` tool.